**We set `ANTHROPIC_OPEN_TELEMETRY_TRACES_MAX_CONTENT_BYTES` in our container, and the content mode in Python. Will both apply?**

No, the variable is ignored for a client built like this:

```python
client = Anthropic(open_telemetry={"traces": {"content_mode": "content"}})
```

Passing `open_telemetry` to an Anthropic SDK client overrides that option's environment variables as a whole, nested keys included. Because the dict omits `max_content_bytes`, the span content limit becomes the default of 0.75 MB, whatever the container says. The same rule holds for `openTelemetry` in TypeScript, Java and PHP, `OpenTelemetry` in C#, `option.With…()` in Go and `.open_telemetry()` in Rust.

You have two fixes. Put `max_content_bytes` next to `content_mode` under `traces`, or drop the argument and set `ANTHROPIC_OPEN_TELEMETRY_TRACES_CONTENT_MODE=content` in the container as well.